**Q: Which tools come with the Lawve AI plugin for Claude?**

Two tools appear on the Lawve AI listing in the Claude marketplace:

- `lawvable_search_skills`
- `lawvable_get_skill_manifest`

Both names begin with the prefix `lawvable_`, which is spelled differently from the plugin's name, Lawve AI. The plugin itself gives access to a curated library of legal AI skills, each covering a specific workflow such as NDA analysis or contract review. Its listing says that users can search that catalog from inside Claude to find the skill that fits a task and can preview the skill's practitioner-authored instructions.